A medical director reviewing suggestions after a claims sweep is most interested in the ones that call for clinical judgment rather than a hard rule. She wants to know what each of those suggestions contains and where its wording would go.

In the fraud-detection skill of Anthropic's anthropics/healthcare repository, these are adjudicate-time checks, markdown files for patterns that need judgment but recur enough to codify. For each one, `proposed-detectors.md` lists three things: the pattern, which existing detector it sharpens (D2, D4, D7 or D13), and the check text to write to a file named by a slug:

```
checks/<slug>.md
```

The `checks` directory is `$CLAUDE_HEALTHCARE_DATA/fraud-detection/checks/`, which the skill's adjudicate and synthesize prompts read. The director can read the proposed check text in full and see which of those four detectors it is meant to sharpen.